**Telling Claude what to make, how to deliver it, and what to use**

A user who wants "a spreadsheet with a tab for each region" or "a one-page summary" has stated an outcome. Asking for a slide deck, a Word document, or a message for pasting into Slack states a format. Pointing to files, links, or apps supplies the inputs Claude will need. Together, these three details make up what a message-box request should contain in the unified Claude experience, the single conversation shared by chat and Claude Cowork.